**One entry, several member tools**

A single item in the Claude API's `tools` parameter can stand for a whole fixed group of tools. Such an item has no `name` field. It takes `cache_control` and `allowed_callers` at its own level, whereas `defer_loading` is set member by member. The membership is fixed by the entry that declares it. This structure is called a client toolset, and it is how both the computer use tool and the browser use tool are declared.